**Four component skills in Dx Devextreme, compared**

Dx Devextreme, the plugin that DevExpress publishes in the Claude marketplace, includes skills that each concentrate on one DevExtreme component. Four of them are set side by side below. The topics shown are examples of what each skill covers.

| Skill | Component | Identifier | Example topics |
|---|---|---|---|
| `devextreme-button` | Button | dxButton | configuration, click handling, icons |
| `devextreme-chat` | Chat | dxChat | configuration, rendering messages, managing users |
| `devextreme-checkbox` | CheckBox | dxCheckBox | configuration, value states |
| `devextreme-datagrid` | DataGrid | dxDataGrid | configuration, columns, data binding |

**What they share.** Each skill helps developers use its component in Angular, React, Vue, jQuery and ASP.NET Core Controls, and each one handles questions about configuring that component. The names follow a common pattern as well: the skill name is `devextreme-` followed by the component name in lower case, and the component identifier is `dx` followed by the component name.

**Where they differ.** The remaining topics reflect what each component does. The Button skill addresses how clicks are handled and how icons are used on dxButton. For dxChat, the Chat skill turns to how messages are rendered and how users are managed. The CheckBox skill deals with the value states of dxCheckBox, while the DataGrid skill covers the columns of dxDataGrid and the binding of the grid to data.